A mentor wants a few plain rules to give a rotation student who keeps swinging between planning every detail and planning nothing. The Parameter Fixation Strategy skill in Anthropic's bio-research plugin lists key principles for deciding which project choices, called parameters, to lock.

The first is "Constraints Engender Creativity," on the grounds that limitations focus resourcefulness. The second is the One Parameter Rule: fix one meaningful constraint and let the others float, meaning they stay open to change. To pick that one, the skill says to match it to strengths by fixing the parameter in which the scientist has an advantage. A further principle, technique-application match, warns: "Don't force tools into wrong problems." The student would name her strongest advantage, fix that parameter, and check that her method suits her question.